# Runbook: access and permissions for `wag` credentials

**Purpose:** prepare an organization to use workload authorization grants (WAG), the Claude Managed Agents feature that lets an agent call an OAuth-protected MCP server as itself.

## Check first

| Requirement | How to meet it |
|---|---|
| Organization access | WAG is a by-request beta on the Claude API. Apply at claude.com/form/workload-authorization-grants. |
| Beta header | Send `anthropic-beta: managed-agents-2026-04-01`. |
| Compatible MCP server | Confirm WAG support in the server's own documentation. |
| Agent configuration | The agent declares that MCP server. |
| Permission | You can create vaults and credentials in the workspace where the agents run. |

## Who has the permission

The role depends on the workspace. In the Default Workspace, the `developer` organization role has it. In any other workspace, the Workspace Developer role has it.

Three ways of authenticating are accepted: CLI sign-in, Workload Identity Federation, and a Developer API key. An Admin API key is not supported, so automation that holds only an Admin API key needs one of the three accepted credentials for this job.

## Procedure

1. Create a vault, the resource that holds credentials. In the Python SDK:

   ```python
   vault = client.beta.vaults.create(display_name="Service accounts")
   print(vault.id)
   ```

2. Using the printed vault ID, add a credential with `type` set to `wag`.
3. Copy the `issuer` URL from the `auth` object in the response.
4. Register that issuer with the MCP server's authorization server.
5. Reference the vault when you create a session, the same way as any other vault.